A developer debugging usage counts in the Anthropic SDK for Rust asks what should happen when a late streaming update leaves a value out, sends an empty list, or reports a counter as null.

The Claude SDKs' shared rules in the CLAUDE.md of anthropics/anthropic-sdk-rust answer each case for the accumulators, the code that builds a message from stream events. A `message_delta` field is applied only when it is present. An omitted key keeps the earlier value. A present key replaces the earlier value, even when it is an empty list. A `null` usage counter counts as omitted, so the earlier count stays.

When he reviews the accumulator, he checks that a missing key and a `null` counter leave the message untouched, and that an empty list does overwrite the list that was there.